**Q: Options for marking text itself with the PDF Viewer annotate command?**

There are four text markup annotation types in `/pdf-viewer:annotate`, the collaborative annotation command of the PDF Viewer plugin in Anthropic's anthropics/knowledge-work-plugins repository. They are `highlight_text`, highlight, underline and strikethrough. The first two are listed as separate types despite their similar names: `highlight_text` finds the text automatically, and the command marks it as the preferred choice. Text markup is one of five groups of annotation types that the command lists, alongside comments, shapes, stamps and images.